A podcast editing product has Claude start an audio cleanup job, after which Claude has nothing to do until the file is ready. The developer needs to decide where the pause happens and what ends it.

With async tools on the Claude Messages API, the job's call first gets a `running` result, and Claude can then call the declared `wait` tool. The waiting happens on the application's side, with no request open. Anthropic's example Python loop handles a response that calls only `wait` according to what is running. If a call is running, the loop holds the wait call, meaning that it leaves it unanswered, until a running call finishes or the time limit passes. It then answers the wait call and sends the late results in the same message. If no call is running, the loop answers the wait call right away.